**Q: Batch mode in outreach-composer is just mail merge, right? One opener with the company name swapped in?**

No. In the sample batch output of outreach-composer, a skill in Anthropic's Small Business plugin, the structure is shared but the opening is not. All 12 prospects get the same 4-message sequence, and each message 1 opens with that company's own trigger, meaning a specific event such as a job posting or a second location opening. The sample describes this as "no shared opener, no merge-field templating."

The sample also covers a company for which no trigger turned up. Its entry for the made-up Alder Ridge reads "No trigger found — honest cold intro, shorter", so that prospect receives a briefer cold introduction.